**`blocked` versus `done`**

`blocked` is the `state` that `claude agents --json` gives a Claude Code background session that cannot continue without you. The causes are a question it asked, a permission or sandbox decision, an error only you can clear such as an expired login, or a missing first prompt when you started it without one. `done` means the last turn finished what you asked and the session is ready for another prompt, whether or not its process is still alive. These states come from agent view, a research preview feature.